**Q: I'm doing an audit of our Claude Enterprise MCP tunnel and hoped one screen would list every expiry date. Is there such a thing?**

No single view has them all. Where a date lives depends on the credential and on your certificate option:

- **Tunnel's page in claude.ai:** the connect token's date under every option, plus the certificate authority (CA) date under the setup token or "Your own CA" option.
- **Your install:** the server certificate's date under the setup token or "Your own CA" option.
- **Your own records:** with "Your own server certificate", you set the dates of both the server certificate and its CA.

An Owner or Primary Owner reaches the tunnel's page from **Organization settings > Tunnels**.